**What is a "transparency log" in general, and why would it catch tampering?**

*I keep seeing the term around Anthropic's Access Transparency feature and don't get the underlying idea.*

It is a technique that makes a record tamper-evident. Entries can only be added at the end. Whenever the log grows, the operator signs a checkpoint, a brief statement committing to all entries so far by way of a Merkle tree hash.

If you keep a checkpoint, you can later demand proof that the current log still holds everything it covered, unmodified and in the original order. Deleting or rewriting a covered entry is therefore detectable by you. Certificate Transparency and the Go module checksum database rely on this approach, and so does the beta Access Transparency log in the Claude Compliance API.